**Refreshing or disabling a shared Claude chat link**

*I thought a shared Claude chat link updated live, but my coworker only sees the older messages. Also, can I kill the link when we're done?*

The link points to a snapshot, and later messages stay private by default. For a chat in a project on a Claude Team or Enterprise plan, bring the snapshot up to date by opening the "Share" menu and clicking "Update" beside "New messages since last shared." To stop sharing, go to the "Share" menu again, click the visibility dropdown, and switch the chat from "Shared" to "Private." That change disables the direct link.